Paragraphs from a supplier contract show up in the logs of a hotel group's screening server, which puzzles the developer, since the server was set up not to receive uploaded files from Claude.

The text arrived in a prompt frame. In Inference hooks, the Claude Enterprise feature that holds items for an allow or deny verdict from the organization's AI security server, **Send file content** governs only file frames, the messages about uploads that the beta file checks send. With it off, those frames contain no bytes or text from the file. A separate switch, **Check prompts and tool calls**, is on by default, and while it is on Anthropic also sends prompt frames. A prompt frame can hold text extracted from a file the server already allowed. The hotel group's server should therefore expect file text in prompt frames even with **Send file content** off.